**Q: One of our MCP servers reads `ANTHROPIC_API_KEY`. On machines with `allowedAdminConsoleOrgUUIDs`, Claude Code stops using the key once I sign in. Does the server lose it too?**

No. While you're signed in to your organization on a computer with `allowedAdminConsoleOrgUUIDs`, Claude Code sends its requests through the Enterprise Admin Console's connection when it uses that connection, and leaves the key alone for its own traffic. The programs it launches are another matter: hooks and MCP servers are still given `ANTHROPIC_API_KEY` and `ANTHROPIC_AUTH_TOKEN`. Your server can keep reading the variable as before. Admins should keep the reverse in mind as well, since signing in doesn't hide these two variables from hooks or MCP servers.